A moving company lets its dispatch agent reach a partner's truck-booking system while a job is being arranged. When the booking is confirmed, the backend is meant to disconnect that system from the running session. Logs show a `400` on that step, and the agent can still book trucks.

The partner system is attached as an MCP server with a matching toolset. In self-hosted Claude Managed Agents 0.20.0, removing an MCP server from a session takes two changes in the same update: drop the MCP server and drop its toolset. An update that removes only one of them returns `400`, and the agent keeps its access.

The backend should send a single update containing both removals. It should also treat a `400` from this call as a sign that the agent is still connected.